A stock-photo archive captions images with Claude through a Go worker and a Rust worker. Both should pause the queue when the monthly spend cap is reached, rather than treating it as a rate limit. On the Messages API, that 429 carries an error code, a value in `error.details.error_code` that names one specific cause. The Go and Rust SDKs test codes by comparison, not by catching a class. Go has one constant per code, compared on a `*anthropic.Error` that `errors.As()` fills:

```go
apierr.ErrorCode() == anthropic.ErrorCodeEnforcedSpendLimitReached
```

Rust uses a guarded arm, with `ErrorCode` from `anthropic::error`:

```rust
CallError::Api(error) if error.error_code() == Some(&ErrorCode::EnforcedSpendLimitReached)
```

Rust takes the first matching arm, so this one precedes a general 429 arm. Claude Managed Agents doesn't add this code.